With an API key stored in `ANTHROPIC_API_KEY` and a Workspace ID stored in `WORKSPACE_ID`, one terminal command retrieves that Workspace's members from `api.anthropic.com`. The key goes after the word `Bearer` in the `Authorization` header:

```bash
curl https://api.anthropic.com/v1/organizations/workspaces/$WORKSPACE_ID/members \
    -H 'anthropic-version: 2026-10-21' \
    -H "Authorization: Bearer $ANTHROPIC_API_KEY"
```

This curl request calls the Claude API's List Workspace Members endpoint.